**We only need two or three workspaces on Claude Platform on AWS. I assumed I'd have to write Admin API calls for that. Is there a point-and-click route?**

There are two. The AWS Console lets you create a workspace, update it or archive it. The Claude Console supports the same three operations, on the condition that you hold the Admin role there. Without that role, the Claude Console option doesn't apply to you.

The Admin API remains available, for example when a CI/CD role provisions workspaces automatically. To reach the Claude Console at all, your IAM principal needs the `aws-external-anthropic:AssumeConsole` action. The managed policy `AnthropicFullAccess` allows it, `AnthropicLimitedAccess` allows it only under a condition, and a custom policy can also grant it.